# Data inventory: what is sent, cached and logged with Claude structured outputs

A structured outputs request involves a JSON schema, a prompt and a response. This inventory lists where each one ends up. The feature is stable on the Claude API, Amazon Bedrock, Amazon Bedrock (bedrock-runtime), Claude Platform on AWS, Claude Models on Google Cloud (both Anthropic managed and Google managed) and Microsoft Foundry.

**The schema as sent.** It may not match the one in your code. When a schema uses unsupported features, most SDK helpers remove the unsupported constraints, add them to the field descriptions, put `additionalProperties: false` on all objects and keep only supported string formats, in that order. Helpers that validate responses later compare the response with your original schema; others omit that step. The Java SDK does not transform schemas.

**The schema as cached.** Structured outputs have qualified eligibility for zero data retention (ZDR). The JSON schema is the only item cached, and it is held for up to 24 hours since last use. Restrictions apply to Covered Models.

**Prompts and outputs.** Under the same terms, neither your prompts nor Claude's outputs are stored.

**Strict tools.** Setting `strict: true` on a tool enables strict tool use, which runs on the same grammar pipeline as structured outputs and falls under the same terms.

**Error messages in your application.** In the Java SDK, a failure to convert the JSON response into a class instance yields an error message that contains the JSON response, as an aid to diagnosis. Writing that message to a log writes the response with it. When a response might include sensitive information, avoid logging it directly or redact those details first.